`claude mcp` commands in Claude Code accept server names built only from letters, numbers, hyphens, and underscores. Claude Desktop has no such rule for its Model Context Protocol (MCP) servers, so the two can disagree during an import:

```bash
claude mcp add-from-claude-desktop
```

This command, which works on macOS and WSL, can't import a server whose name holds any other character, such as a space. It reports every name it rejects, skips those servers, and goes on to import the rest of the servers you selected.